**When Claude reads a Slack reply but doesn't treat it as a request**

Suppose an allowed member starts a Slack thread with Claude Tag and a colleague adds "also update the summary," yet Claude does nothing with that instruction. The reply arrived labeled as sent by a person who can't use Claude, so it may serve as context but not as a request. The same colleague's channel posts never set off Claude's automatic, untagged replies. Both behaviors come from Enterprise role restriction, which applies when a member's roles lack the **Claude Tag in Slack** capability.